**My Anthropic usage report grouped by `user_profile_id` has a row where the ID is `null`. Is that a bug?**

That row is expected, and it is the one you care about. When you group a report from the Usage and Cost Analytics API (beta) by `user_profile_id`, each user profile with usage gets a row, and one extra row with `user_profile_id` set to `null` collects the usage that named no user profile.

To see how much traffic went unattributed, compare the `null` row's `requests` with the total across all rows. Page through the entire report first, because a partial total skews the comparison. This measurement is available on the Claude API and Claude Models on Google Cloud (Anthropic managed).